`design_project_artifact_published` is a Compliance API activity type that records a Claude Design project's content being published as a claude.ai artifact. Publishing in this way makes a snapshot of one of the project's files viewable outside the project's sharing settings. The type is returned by `GET /v1/compliance/activities` and can be selected there with the `activity_types[]` query parameter.

```
GET /v1/compliance/activities?activity_types[]=design_project_artifact_published
```